**Starting from a workspace ID, what can I do with the service accounts in that workspace through the Python SDK?**

Five operations are available on `client.beta.organization.workspaces.service_accounts`, a beta resource in the Anthropic Python SDK. On /v1/organizations/workspaces/{workspace_id}/service_accounts, `list(workspace_id, **params)` sends GET and returns `SyncPageCursor[BetaServiceAccountWorkspaceMember]`, and `add(workspace_id, **params)` sends POST.

The other three work on /v1/organizations/workspaces/{workspace_id}/service_accounts/{service_account_id} and take `(service_account_id, *, workspace_id)`: `retrieve` (GET), `update` (POST, also accepting `**params`) and `remove` (DELETE). `add`, `retrieve` and `update` return `BetaServiceAccountWorkspaceMember`, while `remove` returns `ServiceAccountRemoveResponse`.

```python
page = client.beta.organization.workspaces.service_accounts.list(workspace_id)
member = client.beta.organization.workspaces.service_accounts.retrieve(
    service_account_id, workspace_id=workspace_id
)
```